The download link for a Claude organization data export requires a signed-in session. When a Team or Enterprise Primary Owner receives the link by email after the export is processed, they must be signed in to their Claude account to download the data with it. Having the email alone is not enough.